**Effort set per turn in Claude Code**

Effort set per turn pairs a beta header with `output_config.effort` on `role: "system"` entries, on models such as Opus 5.5, Sonnet 5.5, Haiku 5.5, Fable 5.2 and Fable 5.1. Such an entry is either a system message or one with empty content. If an LLM gateway strips the field from an empty entry, Claude Code gets a `400` with `messages.N: system content must contain at least one block`. Forward both parts, or stop the field and the empty entries, for example through managed settings:

```json
{
  "env": {
    "CLAUDE_CODE_DISABLE_EXPERIMENTAL_BETAS": "1"
  }
}
```